**Default effort levels by model in Claude Code**

Each model that supports effort has a default effort level, which Claude Code uses when no environment variable, in-session pick, `--effort` flag or setting supplies one. The default is `medium` for Fable 5.2, Opus 5.5 and later, Sonnet 5.5 and later, and Haiku 5.5. Opus 4.7 defaults to `xhigh`. Other models with effort support default to `high`. One exception applies: if your organization sets a default effort level for its organization default model, that level is the default whenever you run that model.